**A worked example of filling a missing OEE component**

The OEE reference of Claude for Manufacturing's `daily-production-report` skill uses a hypothetical plant with no routing standards, whose performance is therefore unknown, to show why 1.0 must not stand in for a missing component. Such a plant would report:

```
Availability 0.78 × Performance [unknown as 1.0] × Quality 0.96 = 75%
```

The file notes that 75% looks like a decent day but is arithmetic on a value nobody measured. A real performance of 0.71 would have made OEE 53%.